**Structured outputs in a CMEK organization**

Structured outputs are not available for Claude Fable or Claude Mythos models when the organization is a CMEK organization, and strict tool use is excluded in the same case. Outside that combination of model family and organization type, the two features are generally available on the Claude API, Claude Platform on AWS, Amazon Bedrock, Google Cloud Vertex AI and Microsoft Foundry.